**What are the signs that I should move off Claude's default thinking settings?**

On Claude Platform, thinking is the reasoning Claude does before it answers, and four situations call for adjusting it:

- You want visibility into how Claude arrived at an answer. The default response leaves the thinking text out.
- Hard questions are coming back with shallow answers.
- Routine requests are costing you more reasoning than they need.
- Your agent runs long tasks and users have no way to tell what's going on.

The first and last concern what you or your users can see, while the middle two concern how much reasoning takes place. If none applies, because you display only answers and are happy with their quality and cost, the default is the right setting.